**We swapped the model and rewrote the prompt template in the same commit, and our Claude agent eval improved. Can we credit the new model?**

Not from that run, because two layers changed at once. The scaffold, meaning the tools, step budget, retry policy and templates around the model, can produce results that look like model capability from outside. A missing tool, a tight step budget, a retry policy that gives up early, or a template that drops context each resembles a capability gap. Your old template may have been the limitation.

Where practical, vary one layer while holding the other fixed. Run the new template with the old model, or the new model with the old template, and attribute the gain to the layer whose change produced it.